Zero data retention (ZDR) is not available for Claude Managed Agents self-hosted sandboxes, the beta feature that moves tool execution to your infrastructure. The stated exception is self-hosted Managed Agents under Legacy ZDR. Sessions are stateful resources, so a session's transcript persists until you delete it, even when its tool calls ran on your own host.